arfiti-configuration is a skill in the Arfiti plugin for Claude that resolves one accounting-configuration problem in the Arfiti finance system through the MCP tools. The areas named for it in the plugin's Claude marketplace listing include accounts, posting profiles, transaction-type posting links, fiscal periods, payment terms and tax codes.